**A museum's agent asks its web agency to republish the site**

After updating exhibit descriptions, a museum's content agent fires a request that triggers a Claude Code routine owned by the museum's web agency. The request leaves from a `limited` cloud sandbox on Claude Managed Agents (beta, header `managed-agents-2026-04-01`). No API key is involved, only the routine's token, so the developer assumes that key-ownership rules don't apply.

They do apply, because the routine's token counts as the key. Since the agency is another organization, the trigger request returns 403, an error that reaches sandboxes in stages from December 14, 2026. Trusting the agency's organization changes nothing here: the request fails even then.

The museum should send the trigger from outside the sandbox, for instance from its own server, and make that change even if the request still succeeds today.